**Summarizing agent history without a hand-built summarizer**

A developer who wants a long Claude conversation condensed automatically once it reaches a token threshold does not have to depend on a minimal homemade routine. A tested, robust implementation exists that does the triggering, gets tool-use pairing right, and uses a typed content block fitting natively among the conversation's other content. These capabilities come with the compaction feature of Anthropic's first-party API.